The owner of a small IT firm earns much of his revenue by selling other vendors' software on to local businesses. Several clients have asked about Claude, and he wants to know whether Anthropic has announced any program for resellers. It has: Anthropic introduced a reseller program for the Claude Partner Network. The announcement came in an article dated Dec 14, 2026, titled "Introducing the reseller program for the Claude Partner Network". It appeared on Anthropic's Claude enterprise announcements page, which carries news on how enterprises and partners are adopting and building with Claude. That Dec 14, 2026 article is the one for the owner to look up, and the name to search for is the Claude Partner Network reseller program.